**Does a separate workspace limit my worker's reach on Google Cloud?**

*I created one workspace per customer inside a single Google Cloud project, expecting each self-hosted Managed Agents worker to be confined to its own. Is it?*

It isn't. On Claude Models on Google Cloud (Anthropic managed), where Claude Managed Agents is in beta, the worker authenticates with Google Cloud credentials, and its IAM role covers every workspace in the project. Splitting the project into workspaces puts no limit on what the worker can reach. You may be thinking of the environment service key, `ANTHROPIC_ENVIRONMENT_KEY`, which is scoped to a single environment's work queue, but a worker on a cloud platform doesn't authenticate with that key. To separate untrusted workloads here, give each one its own Google Cloud project.